**One unsupported backup model fails the whole request**

Listing three backup models, of which two support async tools, isn't good enough. On the Claude Messages API, once a request has the wait tool, a result marked `status: "running"` or a late result, a single listed model without support causes a 400 error. Retrying on another model in your own code doesn't avoid the requirement, since that model needs support too. One setting skips unsupported models, at the risk that a refusal stands when its category has no model left: `fallbacks: "default"`.